**`claudeTag.slackChannels` (Anthropic TypeScript SDK, beta)**

`client.beta.organization.claudeTag.slackChannels` manages Claude Tag Slack channels with five beta methods in the Anthropic TypeScript SDK. `create` (POST) and `list` (GET) use /v1/organizations/claude_tag/slack_channels. `retrieve` (GET), `update` (POST) and `delete` (DELETE) take an `id` and use /v1/organizations/claude_tag/slack_channels/{id}. The methods `create`, `retrieve` and `update` return `BetaClaudeTagSlackChannel`, `list` returns `BetaClaudeTagSlackChannelsPageCursor`, and `delete` returns `BetaClaudeTagDeletedSlackChannel`.

```typescript
await client.beta.organization.claudeTag.slackChannels.create({ ...params });
await client.beta.organization.claudeTag.slackChannels.list({ ...params });
await client.beta.organization.claudeTag.slackChannels.retrieve(id, { ...params });
await client.beta.organization.claudeTag.slackChannels.update(id, { ...params });
await client.beta.organization.claudeTag.slackChannels.delete(id, { ...params });
```